If a teammate published your Linked billing app in the Claude Platform OAuth beta, the review email usually goes to that teammate. For a change to an app that's already live, it usually goes to whoever saved the change. You can also read the outcome of a published app's review on the app's page in the Claude Console. A rejected app can't be republished by you alone. An accepted one is live, its **Who can link** setting says **Any Claude user**, and the OAuth apps page lists its status as **Active**.